Extended and adaptive are two thinking modes across Claude models. Extended thinking is manual: it is the `budget_tokens` mode found on earlier models, and Claude Opus 4.5 uses it. Adaptive thinking hands the decision about how much to think to the model, with effort steering it. Claude Fable 5.2, Claude Opus 5.6 and Claude Sonnet 5.6 have adaptive thinking always on. Claude Haiku 5.5 also uses adaptive thinking.